A proof may say "f is entire of order ≤1, so by Thm 3.1…" when Thm 3.1 requires f to be analytic in a full disk around 0 and a natural boundary on the imaginary axis prevents it. Catching this means copying the theorem's hypothesis word for word, testing each claimed instance from the definition rather than from its label, and noticing near-synonyms such as "entire" vs "analytic on a domain" or "bounded" vs "bounded on the line". Anthropic's math-olympiad plugin calls this check Pattern 5, "Outside the hypothesis class", in `verifier_patterns.md`.